**New to this. What's the order of operations for setting up a workload authorization grant in Claude Managed Agents?**

A workload authorization grant (WAG) lets an agent call an OAuth-protected MCP server as itself. It's a Claude API beta that your organization must request. Setup has five steps:

1. Create a vault, the resource that holds credentials. With the Python SDK:

```python
vault = client.beta.vaults.create(display_name="Service accounts")
print(vault.id)
```

2. Using that vault ID, add a credential whose `type` is `wag`.
3. Copy the `issuer` URL from the `auth` object in the response.
4. Register the full issuer URL with the MCP server's authorization server and give your agents access.
5. Reference the vault when you create a session, just as you would any other vault.